A logistics company manages its laptops centrally, and Tomasz maintains the settings that get pushed to them. A dispatcher received a replacement laptop, her Claude folders were copied over, and her projects didn't show up. Tomasz suspects the two laptops were given different settings.

The company runs Claude Desktop on third-party (3P), which keeps a user's data on the device, and its laptops get their configuration from MDM (device management). When chats, tasks, Code sessions, or projects are missing after an administrator copies a user's data, the value to compare on MDM devices is `deploymentOrganizationUuid`.

Tomasz opens the managed configuration of each laptop. Two states are correct: both configurations set the same `deploymentOrganizationUuid`, or neither sets it. Different values, or a value on only one laptop, fail the check. Devices configured through the Enterprise Admin Console use another check, which is the organization shown in the app's account menu.